**My notes say multi-agent setups in Claude Managed Agents use `"type": "coordinator"`. Is that still what I should write for a new agent?**

`coordinator` is the older type. You may still find it on an agent that already exists, but the `multiagent` field in the Managed Agents beta now has the shape `{type: "multiagent_20261001", workflows?, subagents?, advisor?}`. The three members are optional, and each one is switched by its own `type`, either `{type: "enabled"}` or `{type: "disabled"}`. For example:

```json
{
  "multiagent": {
    "type": "multiagent_20261001",
    "subagents": { "type": "enabled" },
    "workflows": { "type": "enabled" },
    "advisor": { "type": "disabled" }
  }
}
```

This object sits at the top level of the CreateAgent body.